A solo developer making a meal-planning agent has spent a week on plumbing: code that calls Claude, runs whatever tool is needed, and goes around again. He would rather spend that time on recipes and have something else handle the repetition.

That plumbing is the agent loop, and Claude Managed Agents runs it for him, along with the tools. This is the main difference from the Messages API, the other way to build with Claude, where the developer writes each request and any agent loop.

Claude Managed Agents is in beta, which he should weigh before moving over. It also reads files that he uploads and has prompt caching and compaction built in. If he stays with his own loop, he is on the Messages API.